When a free-trial user of a grant-writing tool upgrades, the agent working on their application should lose its spending limit. If the user later cancels, the product team wants the limit back on the same session.

Claude Managed Agents (beta) supports the first half only. Updating a session with `"budget": null` removes its session budget, the hard spend cap, altogether. In Python:

```python
unbudgeted_session = client.beta.sessions.update(session.id, budget=None)
print(unbudgeted_session.budget)  # None
```

Any work that the budget had paused resumes, and the `session.updated` event that results has `budget` set to `null`. The step can't be undone: a session whose budget was removed can never be given another. Since the team wants to restore a limit, it should change `max_list_cost` to a higher value on upgrade. That cap can be lowered later, provided it stays above the session's consumed list cost.